To link a Claude API user profile (beta) back to a record in its own system, a platform can store its internal key for the customer on the profile, such as the key of that end-user's database row. The string may run from 1 to 255 characters. Anthropic neither reads meaning into it nor checks it for duplicates across profiles. The field that holds this key is `reference_id`, which belongs to the `external_user_details` object sent to `POST /v1/user_profiles`.